When the network hiccups, the appointment-reminder service at a chain of veterinary clinics tries its Claude API sign-in again. The developer wrote the loop to fetch one identity token from the company's provider and resend it on each attempt, and now the repeat attempts are being refused.

The service uses Workload Identity Federation (WIF), which trades a signed JWT from your identity provider for a short-lived Anthropic access token. By default, a JWT that carries a `jti` claim is good for one exchange only. Once it has been exchanged, presenting it again is rejected with the reason `jti_reused`. Retry loops holding a cached JWT are the usual cause.

Since this workload obtains its own tokens, the fix is to move the fetch inside the loop. Each attempt asks the identity provider for a newly minted JWT and sends that one to `POST /v1/oauth/token`.